# Worked example: finding the lowest Anthropic Python SDK version for a legacy tool

A maintainer inherits a Python tool written in early 2024 with no version pin for the Anthropic Python SDK (anthropic-sdk-python). The goal is to find the earliest release that had everything the tool uses.

**Step 1. List the dependencies.** The tool runs with Pydantic v2, a library for typed data models, and calls the SDK's forwards-compatible Pydantic methods. It hands the SDK its own client from the httpx HTTP library and catches the SDK's root error type. It calls the Messages endpoint with streaming helpers. One module uses the Bedrock SDK for Amazon Bedrock.

**Step 2. Date each one.**

- Pydantic v2 support was added in 0.3.10 (2023-08-16).
- Forwards-compatible Pydantic methods were added in 0.3.14 (2023-10-11).
- Passing in an httpx client became supported in 0.3.14, which also exported a root error type from the package.
- The Messages endpoint and its streaming helpers were added in 0.8.0 (2023-12-19).
- The Bedrock SDK was included in the package in 0.14.0 (2024-01-31).

**Step 3. Take the newest.** The Bedrock module sets the floor at 0.14.0. Without that module, the floor would be 0.8.0, set by Messages. Without Messages as well, it would be 0.3.14.

**Step 4. Check combinations.** If the Bedrock module itself calls the Messages API, 0.14.0 is too early, because the Messages API for Bedrock was added in 0.18.0 (2024-03-04). The maintainer reads that module before choosing between 0.14.0 and 0.18.0 as the lower bound.